A release engineer is packaging code for customers of a home audio device. A colleague suggests a password-locked archive in the company's private, undocumented file format. The software is under the GNU General Public License v3.0, the license that THIRD_PARTY_NOTICES.md in the anthropics/skills repository reproduces for FFmpeg 7.0.2.

Section 6 rules out both parts of the suggestion. It governs two things: Corresponding Source, all source code needed to generate, install, run and modify the work, and Installation Information, the methods, procedures, authorization keys or other information required to install and execute modified versions in a User Product. When conveyed or provided under section 6, both must be in a format that is publicly documented, with an implementation available to the public in source code form. They must also require no special password or key for unpacking, reading or copying.